**Floor plan in, furnished floor plan out?**

*My interior-design app uploads a room layout to Claude Opus 5.6 through the Messages API. Users want the same picture back with a sofa drawn in and the wall color changed. How do I ask for that?*

No prompt will produce that result. Claude's vision, on Claude Opus 5.6 and the other Claude models, works in one direction: it interprets and analyzes the images you send. It cannot generate, produce or create a picture, and it cannot edit or manipulate an existing one, so both drawing the sofa and recoloring the wall are out of scope. What you can use it for is the understanding step, such as asking what the layout shows or how two layouts sent in one request differ.